A finance operations lead reviewing what Claude can call on her company's data notices that totals and unique-value lookups each seem to come in two halves, and she wants to understand the layout. In the Datarails FinanceOS connector, aggregations and distinct values each have a start tool and a matching result tool, and each of those comes in a by_alias form and a by_id form:

```
start_aggregation_by_alias        get_aggregation_result_by_alias
start_aggregation_by_id           get_aggregation_result_by_id
start_distinct_values_by_alias    get_distinct_values_result_by_alias
start_distinct_values_by_id       get_distinct_values_result_by_id
```

That makes eight tools in four pairs. Reading across a row, the start tool sits beside the tool for its result. The aggregation pairs relate to the connector's ability to aggregate raw finance tables, and the distinct-values pairs cover the unique values in the data.